**`subagents` and `workflows` count in the `ant__` check**

`subagents` and `workflows` each have a `predefined_agents` list, and Claude Managed Agents (beta) includes both lists when deciding whether a new session may start. If an agent in either list has a custom tool whose name starts with `ant__`, the session is refused with a 400 error. The third place covered is the session's own agent, as it stands after any overrides. Java and PHP spell the list `predefinedAgents`. C# and Go use `PredefinedAgents`, under `Subagents` and `Workflows`.